A script running in an agent's sandbox sometimes depends on a library published in a public package registry. In Claude Managed Agents (beta), the environment's networking can be of type `limited` and still let sandbox code reach those registries as well as code hosts. The setting that permits this is `allow_package_managers`, shown here in the Python SDK:

```python
environment = client.beta.environments.create(
    name="quickstart-env",
    config={
        "type": "cloud",
        "networking": {"type": "limited", "allow_package_managers": True},
    },
)
```